The Livestorm listing in the Claude marketplace describes how Claude combines webinar data when the plugin is connected. It states that Claude "cross-references registration, attendance, and session activity in a single conversation, turning raw event data into next steps for marketing and sales." The three data sources named are who registered, who attended, and what happened during the sessions.